**`javascript_exec`: input, output and default state**

`javascript_exec` treats its `text` input as JavaScript, runs it in the page context, and returns the value of the last expression as text. With this input, the page's title is the result:

```json
{ "text": "document.title" }
```

The member belongs to the Claude API's browser use tool (`browser_toolset_20260801`), so the script executes in the browser your application operates. It is disabled by default, and it should stay that way unless it is needed, since any page Claude reads may contain text written to manipulate it.